**Prompt caching in the Claude API**

Prompt caching is a Claude API feature that stores the computational work Claude does on a request's messages so that follow-up requests can reuse it. The initial request writes that processing work to the cache. Later requests read from the cache instead of reprocessing the same content, which makes them both faster and cheaper to execute. The benefit has a condition attached: it applies only when an application repeatedly sends identical content.